**Questions a product manager asks before adding Linked billing**

Linked billing is part of Claude Platform OAuth, a beta whose endpoints, parameters and behavior can change. It lets a product bill Claude API requests to a customer's own Claude organization.

*What do we put in our interface?*
You add a "Link your Claude organization" button on the screen where customers manage billing or integrations. Anthropic supplies the button's HTML, colors and logo, ready to copy.

*What does the customer do after clicking it?*
The browser goes to an approval page at `auth.claude.com`. The person signs in to Claude if needed, selects the organization to link, and approves.

*Can they pick any organization?*
No. The page offers only the organizations of the Claude account that is signed in. Whichever one the person selects is the one that pays.

*Will our test run look like the live flow?*
It has an extra step. Until the app is live, the person who approves must also set a spend cap for the app.

*What are the engineers building?*
They build three steps. First, the back end creates a user profile, the record in your organization that stands for the customer, once, and stores its ID. Second, when the click arrives, the back end sends a pushed authorization request to `auth.claude.com` and redirects the browser to the approval page. Third, `auth.claude.com` redirects the browser back with a code. The back end checks the callback's `state` and `iss` values, exchanges the code for the connection ID and OAuth tokens, and stores them.